A status page at a telecom company summarizes pre-import checks of the firm's Claude Enterprise plugin repository. Today it shows a failure with "0 plugins" and no named culprit, although the repository holds twelve.

The page is rendering a marketplace validation report from the Plugins API (Claude Enterprise only), returned by `validate_repository` or `validate_archive`. `total_plugin_count` is the number of plugins that `marketplace.json` declares, and it is `0` when that file could not be read. The zero doesn't have to mean an empty repository.

The explanation lives in `manifest_error` and `manifest_error_code`. These are set when nothing could be validated: the source was unreadable, or `marketplace.json` is missing, malformed, or over a limit. The page should check `manifest_error_code` first and display `manifest_error` when it is set. When both are `null`, it can move on to `plugin_errors`, the plugins a synchronization would skip.